With one weekend left before a convention demo, the maker of a board-game rules referee needs long game-night chats to stop outgrowing the context window. The question is how much must be written by Monday.

Each way of compacting, meaning replacing older turns with a summary, asks for a different amount of code on the Claude API:

- Compaction at a token threshold (beta) takes one parameter on the ordinary requests.
- Compaction on demand (beta) takes a loop that requests the summary and swaps it into the history.
- A self-built summarizer takes the summarization call, the prompt for it, and the rewrite of the history.

The threshold kind is the smallest change and suits a developer who wants the API to manage context inside ordinary requests. Anthropic still recommends compaction on demand wherever it is available, so the loop is worth considering after the demo.